The `intent.md` template in Anthropic's AI-native SDLC playbook is the organization's format for an idea's markdown proto-spec. It can be encoded as a skill, set up by a technical team member and signed off by a lead. The template can cover the problem, proposed outcome, affected users and systems, constraints, and open questions. The playbook's example intent, for claims status self-service, uses these headings:

```markdown
## Problem
## Proposed outcome
## Affected users and systems
## Constraints
## Open questions
```